**A new hire says she never got her invitation. I want to look it up by address, but our HR sheet has it typed as User@Example.com with capitals. Do I need the exact casing?**

No, casing doesn't matter. On List Invites (`GET /v1/organizations/invites`, in the Claude API's beta organization API), the `email` query parameter filters by the address the invite was sent to. The match is normalized and case-insensitive, the same way the Users list's `email` filter matches.

```bash
curl "https://api.anthropic.com/v1/organizations/invites?email=User@Example.com" \
    -H 'anthropic-version: 2026-10-21' \
    -H "Authorization: Bearer $ANTHROPIC_API_KEY"
```

This finds an invite sent to `user@example.com`. The value is expected in email format.